A contractor named Ravi is writing a client generator for a customer's Zoom Phone integration. He needs the machine-readable definition of the endpoints and the host to prefix to every path.

The Zoom Phone API reference in the Zoom plugin, a partner-built Claude plugin in anthropics/knowledge-work-plugins, names both. The canonical source is the OpenAPI JSON at https://developers.zoom.us/api-hub/phone/methods/endpoints.json, and the base URL is `https://api.zoom.us/v2`. The methods and paths listed in the plugin's reference are generated from the official Zoom API Hub `paths` object, which is why its tables follow that document.

Ravi joins the base URL to a listed path to form a full address:

```
GET https://api.zoom.us/v2/phone/auto_receptionists
```

For authentication details, the reference links to `authentication.md` in the same folder.